"Open build, reviewed spread" is a customization posture in Claude Enterprise, that is, a rule for who may create, share, and scale skills and plugins. Its settings are Skill sharing on and Publishing set to "Requires review". Anyone can build customizations for themselves, but nothing a member submits reaches the organization library until a reviewer approves it. The posture fits organizations that want free experimentation and have a CoE or champions group able to vet what spreads beyond the builder.